**Your first day with a team's existing Managed Agents environments**

Engineers who join a project built on Claude Managed Agents (beta, header `managed-agents-2026-04-01`) usually inherit environments that someone else created. An environment is the stored sandbox configuration that a session, a run of the agent, references by ID. These notes cover `type: cloud` environments and the Python SDK, where `client` is the SDK client.

Start with an inventory. The first call lists the environments, and the second fetches a single one, where `environment.id` is the ID of the environment you want:

```python
environments = client.beta.environments.list()
env = client.beta.environments.retrieve(environment.id)
```

The list may hold entries that nobody remembers. Environments persist until someone archives or deletes them, so an old experiment stays in place until a person retires it.

Next, ask a teammate where changes are written down. The platform does not version environments. If the team edits one frequently, its own record of those edits is what tells you which configuration an earlier session used. Where no such record exists, start one with the date and content of each change.

Seeing many sessions point at one environment ID is normal, and it does not mean that they work in a common directory. Every session gets a separate sandbox instance, a fresh Linux container, and filesystem state does not pass between sessions. A file that last week's session wrote is absent from today's sandbox.

A short or missing `packages` field, which lists packages to install before the agent uses the sandbox, is not necessarily an oversight. Cloud sandboxes arrive with common language runtimes, databases and command-line tools preinstalled, so check what is already there before adding to the list.